**Q: Copied an address from my contacts app into the mail settings of our self-hosted Claude Managed Agents server. Log now says `must be one plain email address`. It is one address, though?**

Check whether a name came along with it. A value like `Night Shift <nightshift@example.com>` includes a display name, which is the readable label in front of the address, and the server's settings don't allow that.

Write the address as `local@domain` and nothing more. In this example the correct value is `nightshift@example.com`, without the label or the angle brackets.

Save the settings and restart the server. Besides the server log, the `check-mail` command shows mail errors, so it's another place to spot this kind of mistake.